A sign-in connection is what results when an app using Sign in with Claude (beta) asks for offline access during a sign-in. Offline access lets the app get new ID tokens later, after the original login. One use is checking that the user's access hasn't ended. Either side can end the sign-in connection: the developer or the user.